**Honestly I'd rather not learn which Claude model does what when old thinking stops matching. Can I design the problem away?**

Yes: make your integration append-only, and your code won't cause failures of the prefix check, the comparison that models with preserved thinking (Claude Opus 5.6, for one) run on content preceding each thinking block. Three habits do it:

1. Return each assistant turn exactly as the API sent it, including thinking blocks with empty text.
2. Build `system` and `tools` once per conversation and resend that copy.
3. Put every update in a new message at the end, and leave it there.

That is one of two ways to get one result on every request. The other is setting `prefix_mismatch_behavior`, available with the beta header `thinking-binding-controls-2026-08-01`.